Someone who wants to know which agent products work with the Agent Skills open standard can find them collected on one page of the Agent Skills documentation. That page catalogs agent products supporting the format and has Shuffle and Alphabetical options for the listing. Its name is the Client Showcase, and its address is https://agentskills.io/clients.